A `role: "system"` message sits inside the `messages` of a Claude API conversation, on models that accept system messages, and carries an operator instruction such as this one:

```json
{
  "role": "system",
  "content": "Plan mode is off. You can edit files."
}
```

A library, proxy or gateway should leave it at that position. On Claude models with preserved thinking, moving it into the top-level `system` field invalidates the thinking that the conversation already contains.